**Prompt caching is GA; compaction and context editing are beta**

Prompt caching offers two durations, 5 minutes and 1 hour, and both are generally available (GA) on the Claude API, Claude Platform on AWS, Amazon Bedrock, Vertex AI and Microsoft Foundry. Compaction and context editing are offered on those five platforms as betas. For Claude Fable 5.2 and Claude Mythos 5.2 on Bedrock, the docs list no on-demand, background or keep-tail compaction, so an application should not count on those modes there.